**Example browser driver in `claude-quickstarts`**

The example browser driver lives at `github.com/anthropics/claude-quickstarts/tree/main/browser-toolset`. It is a minimal implementation, in Python and in TypeScript, of a driver for the SDK's browser toolset, the beta class that works with Claude's browser use tool. The driver controls Chromium through the Chrome DevTools Protocol. It is meant for reading and isn't production code.